A product designer is sketching a "sort by" dropdown for an admin screen that shows the company's AI consumption. Before drawing the menu, he needs the complete list of choices, so that the screen offers nothing the backend cannot name.

The screen draws on the Claude API's beta organization analytics usage endpoint, GET `/v1/organizations/analytics/usage`, which returns token usage across a date range, broken out by dimension. Its `BetaAnalyticsUsageOrderBy` type has five possible values:

- `"output_tokens"`
- `"requests"`
- `"time"`
- `"total_tokens"`
- `"uncached_input_tokens"`

The dropdown can therefore hold up to five entries, one for each string. Three of the values name token quantities, while `"requests"` and `"time"` are the other two. The designer may write friendlier labels for display, but the value behind each entry must match one of these five strings exactly, underscores included.